**`HTTPS_PROXY` in self-hosted sandboxes**

`HTTPS_PROXY` and related variables are how self-hosted Claude Managed Agents sandboxes find the egress gateway, the `cma-egress` proxy between them and the internet. While the gateway is on, it is the sandboxes' only way out. A program that ignores the proxy variables therefore reaches nothing. Java tools such as Maven and Gradle are in this group, because they don't read those variables.